**Paused memory in Chat (Claude Desktop on 3P)**

Pausing memory stops Chat in Claude Desktop on third-party (3P) from using memory, the notes that chats and tasks share. The pause has a limit: a conversation that is already open doesn't always stop using memory at once. For conversations that start while the pause is in effect, Claude Desktop 20.24353.0 or later has them use memory once the user turns memory back on.